**We have hundreds of dreams in our Claude Managed Agents workspace. Can I just set `limit=500` and pull them all in one request?**

No, `limit` tops out at 100, and it defaults to 20. To go further, paginate with the `page` cursor. Dreams, the research-preview jobs that reorganize memory stores, come back newest first. A basic listing in the Python SDK:

```python
for listed_dream in client.beta.dreams.list(limit=20):
    print(listed_dream.id, listed_dream.status)
```

Since you want all of them, note that archived dreams are left out by default. Set `include_archived` to `true` to bring them in. The C# and Go SDKs name these parameters `Limit`, `Page` and `IncludeArchived`.